"Drafted and waiting" and "Covered by someone else" are two parts of the email digest that the inbox-manager skill in Anthropic's Small Business plugin defines. The first lists the sender and a one-line summary of each drafted reply, with similar replies grouped together. The second lists threads that a colleague has already answered. Those get one line each, and Claude writes no draft for them.